Three messages, in a fixed order, make up a hand-written turn with a follow-up in the C# SDK's beta tool runner for the Claude API: the assistant's response, the tool result, and the extra user text. Your code supplies the first two because the runner skips its automatic append once you take over the history. Do this only when the stop reason is `tool_use`. With `message` as the current response and `toolResult` already computed, all three go into a single `runner.PushMessages(...)` call.

```csharp
runner.PushMessages(
    new BetaAssistantMessageParam
    {
        Content = new BetaMessageContentParam(
            JsonSerializer.SerializeToElement(
                message.Content.Select(block => block.Json).ToArray()
            )
        ),
    },
    new BetaUserMessageParam { Content = new List<BetaContentBlockParam> { toolResult } },
    new BetaUserMessageParam { Content = "Give the temperature in Celsius." }
);
```